# One-way doors: thinking blocks and model changes around Claude Fable 5.2

A `thinking` block carries a model's reasoning from one turn to the next, and on the Messages API its portability depends on direction. Claude Fable 5.2 reads blocks written by Claude Fable 5, so a conversation upgraded from `claude-fable-5` to `claude-fable-5-2` arrives with its reasoning intact. Claude Fable 5 can't read what Claude Fable 5.2 writes, so the return trip leaves that reasoning behind. Claude Opus 5.5 can't either: turns that a router or fallback moves there from Claude Fable 5.2 run without those blocks.

Three events commonly cause such a move: a router switch, a client-side retry, and a fallback after a safety classifier refusal. In each case the API removes the blocks the new model can't read and lets the request succeed. The removed input tokens aren't billed.

Because nothing fails, the loss is easy to miss. Sending the `thinking-binding-controls-2026-08-01` beta header makes it visible, with one `input_transformations` entry per dropped block and `reason: "model_binding_mismatch"`. The header's other use is to permit `prefix_mismatch_behavior: "drop_block"`, a stopgap that continues past edited history by discarding the affected blocks and can raise output tokens.

The refusal path deserves its own review when an application comes from Claude Opus 5.5. The code should handle every value of `stop_details.category`, the field that gives the category of a refusal. An explicit `fallbacks` list (a beta parameter) may contain only the targets permitted for Claude Fable 5.2.

Accounts form a similar boundary. The API drops Claude Fable 5.2 blocks produced by another account, so a stored conversation should be replayed through the account that produced it, or through an account linked to that one.